Enforcing labor protections, or bargaining for more than the legal minimum, remains the job of each domestic worker acting alone. Such a worker is typically the sole employee on site and has no coworkers, manager or HR office to turn to. Minimum wage and social security are among the basic protections that left domestic work out for decades, although part of that has since changed. This account comes from Anthropic's case study on the National Domestic Workers Alliance, which built the Claude-based tool Ask Aya.